**Does Enterprise analytics break activity down by person, or only in totals?**

*A colleague told me the Claude Enterprise Analytics API only gives org-wide counts. I was hoping to see, for instance, how many artifacts or pull requests each user had in a day.*

Your colleague is describing just one part of it. The Claude Enterprise Analytics API also has user activity data, which gives daily metrics for each user across several product areas:

- **Chat:** conversations, messages, projects, files and artifacts
- **Claude Code:** sessions, commits, pull requests, lines of code and tool actions
- **Chat and Cowork unified:** chat activity and Cowork sessions
- **Other Claude products**

Both of your examples are covered, with artifacts under chat and pull requests under Claude Code. This engagement data is available on all Claude Enterprise plans and is read with an Analytics API key.